**Got `external_storage_not_available`. Meaning?**

External Storage can't be used for that Workspace. In the Claude API's beta organization endpoints, External Storage means a bucket in your organization's own cloud account that you register with Anthropic. When it isn't available for a given Workspace, the API accepts only `internal` storage there and answers with HTTP 400 and the code `external_storage_not_available`. The code itself doesn't carry the reason, since its details object, `BetaExternalStorageNotAvailableErrorDetails`, holds only `error_code`. Read the error's `message`, which says why External Storage is unavailable for this Workspace.